**Subtitles, translations, and subtle meaning**

*I translate film subtitles with the Claude API, where nuance is everything. Someone said AI watermarks nudge the wording until it reads oddly. Should I expect drift?*

Not from this watermark. Text generated by supported Claude models carries Anthropic's text watermark, and the watermark doesn't change the output's meaning, its quality, or its readability. Your subtitle lines aren't padded by it either, since it adds no tokens or hidden characters.

To see whether the model and platform you translate with are covered, check the support article "How Claude marks AI-generated content" at https://support.claude.com/en/articles/16266773-how-claude-marks-ai-generated-content.